Long-polling is how a worker for a Claude Managed Agents self-hosted sandbox receives work. The worker is the process you run to execute tools for an environment with `config.type: "self_hosted"`, and it long-polls Anthropic's work queue from inside your network. Connections start on your side. Anthropic never dials into your network, which makes the connectivity outbound-only.